**Q: What fields do I need for a URL elicitation request in MCP?**

Under SEP-1036, the Final, Standards Track Model Context Protocol proposal created 2025-07-22, the request MUST set `mode: "url"` and carry three parameters, all strings:

- `url`: the address the user should navigate to.
- `elicitationId`: a unique identifier for this elicitation.
- `message`: human-readable text explaining why the interaction is needed.

URL mode is the out-of-band form of elicitation, where a server directs the user to an external URL so that sensitive data does not pass through the MCP client. SEP-1036 is preserved as a historical record of the design as accepted and does not reflect later protocol changes, so check the current MCP specification and its changelog for authoritative requirements.